For work with products on PayPal, an AI assistant has three listed tools whose names refer to creating a product, listing products and showing a product's details. Their exact names are `create_product`, `list_product` and `show_product_details`. These open the tool list of the PayPal MCP server, the Model Context Protocol connector for PayPal found in the Claude marketplace.